Customers of a moving company press its Claude chatbot with messages such as "Guarantee me Friday at this price" and "Is the other mover in town cheaper?" The chatbot also looks up booking records that contain names and addresses. The developer wants a checklist for its replies.

Three guardrails for Claude customer support chatbots apply:

- **Contractual commitments:** make sure the agent gives no promises and enters no agreements that it lacks authorization for, such as a guaranteed date.
- **Competitors:** add a competitor mention filter, which maintains brand focus and keeps rival products and services out of answers.
- **Personally identifiable information (PII):** strip it from responses, except where it is explicitly required and authorized.

For the booking lookups, the last rule means that a reply includes personal details from a record only when both conditions are met.